A developer at a shipping company runs a Model Context Protocol (MCP) server with tools for booking freight. The steps for using those tools in the right order sit in a wiki, and colleagues paste them into their AI application by hand at the start of each conversation.

The MCP Skills extension (`io.modelcontextprotocol/skills`) lets the server expose those workflow instructions, along with any supporting files, directly to connected clients. A client can then do three things: discover which skills are available, retrieve their metadata, and read their contents. Reading uses Resources, the primitive that MCP already has, so the files arrive through ordinary `resources/read` requests.

To use it, the developer packages the booking steps as a skill (a directory with a `SKILL.md` file) and serves it from the freight server. SDK and host support for the extension is still being implemented, so the colleagues' application needs to be checked for coverage.